Prioritization can come built in when a team checks its container images and dependency manifests for vulnerabilities. It takes one continuous integration step, in which each CVE (Common Vulnerability and Exposure) is annotated with data from two places: the CISA Known Exploited Vulnerabilities (KEV) catalog and the Exploit Prediction Scoring System (EPSS). Several open-source scanners work this way, according to Anthropic's post "Preparing your security program for AI-accelerated offense."